Next quarter, a vendor of museum audio-guide scripting tools plans to move its clients to a Claude Fable model on Amazon Bedrock, across several AWS Regions. The small galleries among them don't use Enterprise Frontier Safeguards (EFS), which keeps retained prompts and responses in customer-controlled storage. The launch checklist covers user profiles, the records that identify each client to Anthropic, but lists nothing at the account level.

One account setting is missing. To serve Claude Fable models or Claude Opus 5.6 to end customers without EFS, a platform must set its AWS account's retention mode to `aws_review`, and it must do so in each Region that it uses:

```bash
aws bedrock put-account-data-retention --mode aws_review --region us-east-1
```

The galleries need no Bedrock project; their requests carry only a user profile ID. Amazon stores and reviews any of their requests that are retained.